**Q: My TRES export has just one tab, raw_data, and nothing else. How can anyone tell what report it is?**

The columns give it away. According to the tres-report-analyzer skill in the TRES Finance plugin for Claude Code, exports with a single `raw_data` tab map to report types like this:

- COGS Lot columns: Cost Breakdown
- Rollup Parent TX Hash: Rollup Breakdown
- About 8 columns including Sync Status: ERP Post-Sync
- Price Source column: Asset Fiat Values
- Purchase Date and Remaining Quantity: Cost Basis Stack
- Sub TX Index and Is Taxable: Cost Basis Inventory
- Wallet registry columns: Organization Wallets
- Basic transaction columns: Transaction Ledger

A one-tab file with a Price Source column, for example, is treated as an Asset Fiat Values report.